The export that Anthropic emails when a personal Claude account closes has limits. It may be missing some newer chats or their messages, and it cannot be repeated, so users should export their data before the account closes. If the emailed link has expired or won't open, the user should contact Support soon, because the export can't be sent again once the account's data is deleted. An owner of the user's organization may need to reach out on their behalf.